**`previous_value` and `current_value` in settings updates**

Within the `updates` array of a `claude_organization_settings_updated` activity, returned by `GET /v1/compliance/activities` in Anthropic's Compliance API, `previous_value` is the setting value immediately before the change and `current_value` is the value immediately after it. Their type depends on the entry. The `name` entry (organization name) uses strings or null, and the `capabilities` entry (organization capabilities) uses arrays of strings or null.

```json
"updates": [
  {
    "type": "name",
    "previous_value": "Example Labs",
    "current_value": "Example Labs Inc"
  }
]
```